Someone who wants minutes from a meeting, show notes for a podcast episode or subtitles for a video first needs the spoken audio as text, with each speaker identified. The Claude marketplace lists a plugin for this job. It transcribes meetings, interviews, podcasts and videos with speaker labels, and the resulting transcript becomes the basis for those documents. The plugin is called Scriptivox.